Operators who process forms, lawyers who organize contracts, accountants who handle tax documents and researchers who review papers have one thing in common: a viewer alone does not cover their PDF work. The Claude marketplace listing for PDF Tools names these groups as its best fit. By the same listing's account, PDF Tools handles encrypted PDFs, municipal packets, scanned documents, financial statements, invoices, technical manuals, research papers, contracts and forms.